**Q: About to hand-roll a loop that catches Claude refusals and tries my backup models. Does the Anthropic SDK already have this?**

It does. Client-side fallback is a middleware in the Anthropic SDKs that retries a refused request on the fallback models you list. SDK middleware is a hook that runs code before each request is sent and after its response is received, so the retry logic lives in your application's SDK layer.

The refusals in question are classifier refusals: safety classifiers on some models can decline a request, and that decline arrives as a normal response, not an error. If you prefer that the API perform the retry inside the same call, the counterpart feature is server-side fallback.